**Q: My client has a held-away account whose holdings I never supplied. I take it the wash-sale check in the Claude for Financial Advisors rebalance review doesn't cover it?**

Right. The `portfolio-rebalance-review` skill applies the 30-day wash-sale window, which runs both before and after a sale, across only the household accounts whose holdings and transaction history were actually gathered. Being connected is not the same as being gathered. Your held-away account sits outside the check, and so does a connected account whose feed returned no cost basis or tax-lot detail. Where the check couldn't reach the whole household, Claude is told to name the accounts it covered and the ones it didn't. That same scope goes into the memo's wash-sale line in place of a bare "yes".